`.Raw()` and `.Valid()` give complementary views of one property in Anthropic Go SDK responses. Take an illustrative `Animal` struct with `Name`, `Owners` and `Age` fields and the input below. `Owners` is valid with raw text `"1"`. `Name` and `Age` both fail `.Valid()`, but `.Raw()` separates them: `respjson.Null` (`"null"`) for `Name`, and `respjson.Omitted` (`""`) for `Age`.

```go
var res Animal
json.Unmarshal([]byte(`{"owners": 1, "name": null}`), &res)

res.JSON.Owners.Valid()                // true
res.JSON.Owners.Raw()                  // "1"
res.JSON.Name.Raw() == respjson.Null   // true
res.JSON.Age.Raw() == respjson.Omitted // true
```